**Open session** shows the complete session behind a risk detection finding in Claude Managed Agents. To reach it, an administrator expands the finding, whose **From the transcript** part holds the evidence, opens one of the excerpts, and clicks **Open session**. The whole session is then available to read, not only the excerpted part.